"Building for production ready use-cases: How Lovable scales with Claude" is a webinar that Anthropic and Lovable present together, available on demand on claude.com. Anthropic's page for it bills the session as a technical deep dive showing why leading engineering teams are choosing Claude for production environments. The featured speakers are Anisha Bhalla (GTM, Anthropic), Alexandre Pesant (AI Lead, Lovable) and Prithvi Rajasekaran (Applied AI, Anthropic).